# Connectors in Claude: what they are and what you need

A connector is a link between Claude and an outside app or service. Your calendar, your documents and your issue tracker are typical examples. With the link in place, Claude can find information in the service and take actions there for you.

Adding a connector involves two accounts. The first is your Claude account, signed in at claude.ai or in the Claude desktop app. The second is an account with the service you are connecting. That service is run by its provider, and the provider may require its own account or a paid plan. Some connectors let you sign up with your Claude account while you connect.

Team and Enterprise plans split the job between two roles. An Owner adds the connector for the organization, and members then connect to it with their own account.

The Connectors directory lists the connectors that Anthropic and other providers offer. Its address is https://claude.ai/customize/connectors. In the Claude desktop app, you reach it from the sidebar by selecting **Customize** and then **Connectors**. If the sidebar shows **Plugins** instead, select **Plugins**.

The directory is not the only way to add a connector. When the service you want has no listing there, you can still add it as a connector, provided you have its server URL.